**`tenant_restriction_violation`**

`tenant_restriction_violation` is the error code returned when a user's organization isn't on the allowlist enforced by Tenant Restrictions, Claude's network-level access control for Enterprise plans and Console organizations. The request fails with a 403 status and the error type `permission_error`, and the message directs the user to an IT administrator:

```json
{
  "type": "error",
  "error": {
    "type": "permission_error",
    "message": "Access restricted by network policy. Contact IT Administrator.",
    "error_code": "tenant_restriction_violation"
  }
}
```